**Q: Just confirming before I set this up: the CPT connector for Claude for Healthcare's procedure-coding skill is optional, right?**

Yes, that's correct. The procedure-coding skill uses a connector called `cpt_codes` for CPT coding only if one is configured. That connector has two tools, `cpt_search_codes` and `cpt_lookup_code`. If you leave it out, the skill's README says it proposes CPT codes from model knowledge and flags them as pending verification against your licensed CPT source. The optional status applies to CPT alone. HCPCS Level II coding in the same skill requires the `hcpcs_codes` MCP connector.